Before approving a new tool, a sales director asks a pointed question: when Claude briefs a rep on an account, what is the briefing based on? He has seen generic summaries before and wants to know where the substance comes from.

For the Common Room plugin, in Anthropic's knowledge-work-plugins repository, the answer lies in its connection. The plugin links Claude to Common Room's MCP (Model Context Protocol) server and adds ten skills for the most common rep workflows. Its README states that every output is grounded in real Common Room signal data, and names four kinds:

- 1st-party product signals
- 2nd-party community signals
- 3rd-party intent signals
- research from RoomieAI and Spark

The director can therefore tell his team that, according to the README, the plugin's outputs draw on those signals and that research.